A job-application helper fills in forms on careers sites. Sometimes the form redraws itself after a dropdown changes, and the button Claude asked to click can no longer be found under its earlier label. The developer's first idea is to guess which new element was meant and click that.

The browser use tool (`browser_toolset_20260801`) on the Claude API handles this case with an error result. Claude points at page elements with references such as `ref_3`. When a reference is stale or unknown, the application that runs the browser answers the call with `is_error: true`, echoes `"toolset_name": "browser"`, and says how to recover:

```json
{
  "type": "tool_result",
  "tool_use_id": "toolu_01D7FLrfh4GYq7yT1ULFeyMV",
  "toolset_name": "browser",
  "is_error": true,
  "content": "Error: ref_3 is stale or not found on the current page. Re-read the page to get fresh references."
}
```

The text names the failed reference and suggests re-reading the page, so Claude has a concrete next step.